**For a long time I've forced a tool call just to get predictable JSON out of Claude. What's the option that doesn't involve forcing?**

Leave the Messages API `tool_choice` parameter at `auto`, then decide which JSON you care about.

If it's the arguments that Claude passes to a tool, and you want them to match the tool's schema, use strict tool use: put `strict: true` on your tool definitions. If it's Claude's response itself that needs a fixed JSON shape, use structured outputs.

The switch is necessary on Claude Fable 5.2 and 5.1, Mythos 5.2 and 5.1, Opus 5.6 and 5.5, and Sonnet 5.6 and 5.5, where the forcing types `any` and `tool` produce a 400 error. `auto` is accepted by every Claude model.